A computer toolset class ships in two Claude SDKs, Python and TypeScript, and its status is beta. It targets `computer_toolset_20260801`, the toolset that gives Claude screenshot, mouse and keyboard control of a desktop. The class is one suggested starting point, and a partner's integration is another. Using either is optional, since a developer can also handle the computer use tool calls directly in their own code.